Support tickets for Mei's Model Context Protocol (MCP) server rarely say which release a customer was running, so she has been stuffing the release number into log messages by hand. MCP version 2026-07-28 has a standard place for it: the optional result `_meta` key `io.modelcontextprotocol/serverInfo`, which identifies the server software producing the response. Its value follows the `Implementation` schema, where `name` and `version` are required and other fields are optional. Servers SHOULD include it on every response unless specifically configured not to.

In the result that closes a `subscriptions/listen` stream, it looks like this:

```json
"_meta": {
  "io.modelcontextprotocol/serverInfo": { "name": "InventoryServer", "version": "2.3.0" },
  "io.modelcontextprotocol/subscriptionId": "listen-1"
}
```

The value is self-reported and unverified, meant for display, logging and debugging. Clients SHOULD NOT change behavior or make security decisions based on it.